A product manager keeps postponing tests of her team's Claude prompt because she assumes she needs several hundred labeled examples, and nobody has time to prepare them.

She can begin with far fewer. An eval is a test that models take, made of cases, each an input with its expected answer. Claude Academy's Introduction to Evals course notes that teams often read "volume" as hundreds of cases, yet 20 to 50 simple ones make a great start. The course's own example, for the fictional engineering consultancy Meridian, uses 50: 30 typical reports, 10 reports that cover several projects, and 10 missing-risk cases, which are reports with no risk section. Meridian includes the two unusual kinds because they arrive often enough to matter. The manager can pick a similar number of real inputs, mixed the way production sends them.